Brandon Fuller, CTO of ABC Legal, counts "not every task deserves an agent" among his working principles from deploying Claude Managed Agents. The cost of an agent is real, so in his view every team has to think in terms of value over cost. The work is picking tractable problems that genuinely save time or create automation, and being willing to say that a given task is not worth an agent. Anthropic published the principle in its August 17, 2026 customer story.